Changing a meeting rather than just reading it calls for tools whose names state the action: sharing in `fireflies_share_meeting`, revoking access in `fireflies_revoke_meeting_access`, moving in `fireflies_move_meeting`, privacy in `fireflies_update_meeting_privacy`, the title in `fireflies_update_meeting_title`, and soundbite creation in `fireflies_create_soundbite`. Three further names concern transcripts: `fireflies_add_transcript_part`, `fireflies_get_transcript_parts` and `fireflies_create_meeting_from_transcript`. Claude gets all nine from the Fireflies connector.